A developer on a warehouse inventory tool was asked to upgrade the Claude integration under `src/`. She edited every call site there, yet fresh installs still pull the old 0.x client, because the version requirement lives at the project root.

Upgrading the `anthropic` Python SDK to 1.x covers the files that declare the dependency as well as the code. Root-level manifests and lockfiles count as part of the job whenever any code under them is being upgraded:

- `pyproject.toml`
- `requirements*.txt`
- `setup.py` and `setup.cfg`
- `Pipfile`
- `uv.lock`
- `poetry.lock`

She looks for `anthropic` entries in whichever of these the project has and changes those pins. Had nothing declared the dependency, as in a bare scripts directory, she would skip creating a manifest, upgrade the code and record the install command in her report.